The Product Counsel plugin (`product-legal`) of anthropics/claude-for-legal adapts to whatever integrations a user already has. When the environment contains an MCP server (a connector that links the plugin to an outside system) for document management, launch trackers, eDiscovery, case management or regulatory feeds, the features that relate to that system use it. Where no such server exists, the plugin falls back to file upload and manual workflows.